**Logging why a request was refused**

A backend developer at a tutoring company keeps a log of responses that Claude declined to give. His code takes the object that carries the details of why a response stopped and reads the refusal's fields straight from it, assuming it always has one shape. He works with Anthropic's beta API types and is about to upgrade.

That assumption needs fixing first. The release notes for version 2.24.0 of Anthropic's `ant` CLI, dated 2026-12-22, reported that `stop_details` in the beta types became a union, meaning a value that can be one of several types. The change arrived in the same entry as support for resumption and server timeouts.

His logging code should check the type of `stop_details` first and read a refusal's fields only after that check confirms the value is a refusal. The note described this change for the beta types.